**Trust model of the Claude Code Base Action**

The Claude Code Base Action (anthropics/claude-code-base-action) is described in its README as "a thin wrapper": it installs Claude Code and runs it with the inputs that the workflow provides. It does not enforce any trust boundaries on its own. Responsibility therefore sits with the caller, meaning the workflow that invokes the action. The caller has to ensure that two things are trusted: the working directory and the prompt.